**New to this. What counts as a "local session" in the Claude Compliance API? Only Claude Code in a terminal?**

It covers more. A local session runs on a user's machine while that user is signed in with a Claude Enterprise account. These products produce them:

* Cowork in Claude Desktop
* Claude Code in the terminal, Claude Desktop, or an IDE extension
* The Claude Science desktop app
* Claude for Microsoft 365 in Excel, PowerPoint, Word, and Outlook
* The Claude add-ins for Google Docs, Google Sheets, and Google Slides
* The Claude in Chrome extension's classic side panel and scheduled shortcuts

Coverage is stable for Cowork, Claude Code, and Claude for Microsoft 365. It is in beta for the rest.